**Where the reason for a denied token exchange should go**

Text placed in `error_description` is never displayed to anyone by Claude, which takes only the `error` code from a token endpoint's error reply. The explanation for a denial therefore belongs in logs on your side. The denial itself can be any non-`2xx` status, with a standard OAuth 2.0 error such as `400` and `{"error": "invalid_grant"}` as the expected form. This is how an authorization server connected to Claude Tag refuses the grant in which Claude offers its identity token for an access token.